JetBrains, a maker of integrated development environments (IDEs), has helped developers work efficiently since 2000. As described in Anthropic's case study of the company, its mission is to make the development process more productive and enjoyable. It pursues that mission by creating tools that understand developers' work and how they write code.